Omar, a freelance developer, drafted his first Claude Code plugin manifest quickly, and it does not pass validation. His `plugin.json` has a name with a space, a path copied from his home folder, a hooks path with no prefix and a two-part version number.

These are the four common validation errors listed in the plugin-dev manifest reference. A name like `"My Plugin"` contains spaces and should be kebab-case. `"/Users/name/commands"` is an absolute path and should be relative. `"hooks/hooks.json"` is missing its `./` prefix. `"1.0"` is not semantic versioning, which uses MAJOR.MINOR.PATCH. Applying all four fixes gives:

```json
{
  "name": "my-plugin",
  "version": "1.0.0",
  "commands": "./commands",
  "hooks": "./hooks/hooks.json"
}
```